Conventional Commits is the format that the anthropic-sdk-rust `CLAUDE.md` requires for commit subjects and PR titles. The forms it lists are:

```
feat(scope):
fix(scope):
chore
docs
```

A `!` or a `BREAKING CHANGE:` footer marks the release as breaking, which means a major version, or a minor version when the version is below 1.0. Only a maintainer adds one of these markers.